**Q: Can a Claude API webhook tell me that a credential in a vault failed to refresh? And how would I know which vault it belongs to?**

Yes. `vault_credential.refresh_failed` is one of four vault credential events in the Claude API's beta webhooks:

- `vault_credential.created`: `BetaWebhookVaultCredentialCreatedEventData`
- `vault_credential.archived`: `BetaWebhookVaultCredentialArchivedEventData`
- `vault_credential.deleted`: `BetaWebhookVaultCredentialDeletedEventData`
- `vault_credential.refresh_failed`: `BetaWebhookVaultCredentialRefreshFailedEventData`

Every one of them includes `vault_credential_id`, the credential that triggered the event, and `vault_id`, the vault that owns that credential. They also carry `organization_id`, `workspace_id` and `id`. Since `id` is deprecated, identify the credential with `vault_credential_id` and find its owner with `vault_id`.